Go code that works with the beta Agents, Deployments, Deployment Runs, Dreams, Environments, Memory Stores, Sessions, User Profiles, or Vaults structs under `client.Beta` will find many `Type` fields retyped in v2 of the Claude API SDK (API version `2026-10-21`). The change covers required fields that hold one value only, which in v1 had enums such as `BetaManagedAgentsTextBlockType`. An optional field like `BetaManagedAgentsBashToolConfigParams.Type` stays an enum. The required ones now take their type from the `shared/constant` package.